**We'd like to measure how long every browser action takes without editing each method in our driver. Is there one place to wrap them all?**

Override `execute` and call the parent's `execute` inside it. In the beta browser toolset of Anthropic's Python and TypeScript SDKs, that gives you a before hook and an after hook, which suit timing, logging, or redacting results.

```python
import time


class TimedBrowser(MyBrowser):
    def execute(self, context, name, input):
        started = time.monotonic()
        result = super().execute(context, name, input)
        print(name, time.monotonic() - started)
        return result
```

`MyBrowser` is your existing driver class. The override has a side effect: the SDK now counts every member (browser action) as implemented. Use `configs` to turn off each member the driver can't serve before you run it.